**Telling Zoom Client View join failures apart**

To react differently to a bad password (3004), a rejected signature (3712) or an absent OBF token, the App Privilege Token needed for external meetings (4012), a Client View app on the Zoom Meeting SDK for Web branches on a number. That number is `err.errorCode`, and `err.errorMessage` supplies the text. The Zoom plugin in Anthropic's knowledge-work-plugins repository reads both inside the `error` callback given to `ZoomMtg.join`:

```javascript
ZoomMtg.join({
  // ... options
  success: (res) => {
    console.log('Joined successfully');
  },
  error: (err) => {
    switch (err.errorCode) {
      case 3004:
        alert('Incorrect meeting password');
        break;
      default:
        console.error(`Error ${err.errorCode}: ${err.errorMessage}`);
    }
  }
});
```